**Q: Hi all! I'm building a little internal dashboard of Claude setting changes. What do I match on for the setting where Claude runs code, and for the one where you talk to Claude out loud?**

Match on `code_execution_enabled` and `voice_mode_enabled`. The first records a change to the organization's code execution setting, which lets Claude run code and create files. The second records a change to the setting that allows voice mode, meaning spoken conversations with Claude.

Both are `type` values of objects in the `updates` array of a `ClaudeOrganizationSettingsUpdated` activity, which the Claude Compliance API returns from `GET /v1/compliance/activities`. Their `previous_value` and `current_value` are optional booleans that may be null.

```json
[
  { "type": "code_execution_enabled", "previous_value": false, "current_value": true },
  { "type": "voice_mode_enabled", "previous_value": true, "current_value": false }
]
```